`ToolsFunc` in Go, and `tools` in Python and TypeScript, is the `EnvironmentWorker` option that determines which tools a self-hosted Claude Managed Agents worker (beta) serves. Its value is a factory: it receives the session's `AgentToolContext` and returns the tool list. Left unset, it yields the standard agent toolset. A custom list has to name every tool the agent can call, because the worker answers no other tool. This Python worker serves bash and one custom tool, `get_order_status`, and nothing else:

```python
worker = EnvironmentWorker(
    client,
    environment_id=environment_id,
    environment_key=environment_key,
    tools=lambda env: [beta_bash_tool(env), get_order_status],
)
```